**Who actually calls the tools in a farm monitoring agent?**

An agriculture startup's agent on Claude Managed Agents uses built-in tools, an MCP server for weather data, and a custom tool that polls soil sensors. The team wants it to stay available to growers during slow polls, and they ask what changes underneath.

Async tools (beta, select models, header `managed-agents-2026-04-01`) change how calls are made. In a session created with `async_tools` set to `{"type": "enabled"}`, the agent can't call its built-in, MCP, and custom tools directly. It writes short scripts that call them, and Anthropic's servers run those scripts.

The arrangement covers every tool kind, so the sensor poll, the weather query and a built-in call can each run while the agent continues. The team's client still has to answer any call that needs a confirmation or a result from the application when its event arrives.